The move from Claude Opus 5.6 to Claude Fable 5.2 has a specific trigger in the capability-first approach, which begins with a highly capable model. Evals for the application are run at `xhigh` or `max` effort, where effort is the parameter that trades intelligence for speed and cost. If those evals still fall short on demanding reasoning or on long-horizon agentic work, the project moves to Claude Fable 5.2.